To react in Claude Code only to automatic compaction and not a manual one, use the matcher `auto` rather than `manual` on `PreCompact` or `PostCompact`. A `logout` ending, like `clear`, `resume`, `prompt_input_exit`, or `other`, is a `SessionEnd` value. A `fork`, like `startup`, `resume`, `clear`, or `compact`, is a way of starting that `SessionStart` filters on. The flag values `init` and `maintenance` belong to `Setup`, and the sources `user`, `session`, and `system` belong to `Interrupt`.

```json
{
  "hooks": {
    "PreCompact": [
      {
        "matcher": "auto",
        "hooks": [
          { "type": "command", "command": "/path/to/before-compact.sh" }
        ]
      }
    ]
  }
}
```